**My chart of revenue against GDP and inflation is done, but now my CFO wants unemployment on it too. Must I start the whole thing over?**

No, continue the same Claude Cowork conversation with a follow-up prompt. Claude pulls the additional indicators from FRED, the economic data site it reaches through Claude in Chrome, and updates the existing chart with all of them. You can add several in one pass:

```text
Add unemployment rate and consumer confidence to the comparison.
Update the chart to show all four indicators against our revenue growth.
```

The four indicators here are the original GDP growth and inflation plus the two new ones. Before the chart goes to the board, check that the FRED values match the quarters you asked for.